**Why a Claude reply is not a plain string**

One reply from the Claude API can hold more than written text: it may also include tool calls and thinking. To carry these different kinds of output, the response is divided into blocks and delivered as an array. A simple text answer usually arrives as a single block whose type is `text`, but that is the common case and not a guarantee. In the Anthropic TypeScript SDK, the array is the `content` field of what `messages.create` returns, so `response.content` has to be treated as a list.